Aisha is program manager at a food bank. Much of what her team decided last month happened in message threads and meetings, and she worries her monthly update will miss it. She also wants the finished update to reach the team without extra copying.

The status-report skill in the Operations plugin, part of Anthropic's anthropics/knowledge-work-plugins repository, addresses both when the right tools are connected. If a chat connector (`~~chat`) is connected, the skill tells Claude to scan recent team discussions for decisions and blockers to include, and to offer to post the finished report to a channel. Posting is offered rather than assumed. If a calendar connector (`~~calendar`) is connected, the skill tells Claude to reference key meetings and decisions from the reporting period. Aisha starts it with `/status-report monthly` followed by her team's name.